blaxel-sdk is the Blaxel SDK skill, included in the Blaxel plugin in the Claude plugin marketplace. Its listing says to use it when creating cloud sandboxes, which it describes as microVMs (micro virtual machines). Three uses are given for these sandboxes: running code, starting dev servers (development servers) and generating live preview URLs.